Two checks decide whether Claude can drive your tools from code it runs in a sandboxed container. The first is the API: the request has to go through the Messages API, which is the interface that carries this capability on every platform that supports it. The second is the model, since only some Claude models qualify; Claude Haiku 4.5, for example, does not. The capability that depends on both checks is programmatic tool calling, which also needs code execution tool version `code_execution_20260120` or newer.